`stoppedByMessage` was added to the output of the Grep and Glob tools in version 0.3.354 of the Claude Agent SDK for TypeScript. It marks the case in which a new message stops the search. The same release widened the `timedOut` field, which became true for an interrupted search as well, so `timedOut` alone no longer proves that a search ran out of time.